A small team runs a nightly job that summarizes thousands of forum posts for a moderation dashboard. A live chat tool in the same product also calls the Claude API. Some requests get declined, and the developer is about to guess from logged output what a declined reply looks like in each pipeline.

Claude Platform calls a declined request a refusal, and its refusals-and-fallback reference has a page titled "Refusal responses" for this need. That page lists the fields of a refusal and explains when a refusal arrives. It also describes how a refusal shows in four settings: batches, threads, compaction, and Managed Agents.

The developer should write the detection code from those documented fields, then read the entry for each of the four settings the product uses. The page is at https://platform.claude.com/docs/en/build-with-claude/refusals-and-fallback/reference/responses.